`get-rest-api-reference` belongs to ThoughtSpot Spottercode, the Claude marketplace plugin for ThoughtSpot developer documentation. The marketplace listing describes it as "Guidance for working with the ThoughtSpot REST API v2". Version 2 is the API version that the description names. It appears under "What's included" between `get-developer-docs-reference` and `get-visual-embed-sdk-reference`.